Marco's Python agent audits a translation repository. He listed two tools as approved, assumed the agent could touch nothing else, and was surprised when the log showed Claude requesting a file edit.

In the Claude Agent SDK, `allowed_tools` is a list of advance approvals, and it doesn't define the complete set of tools Claude may use. With this setting, `Edit` is on neither list:

```python
allowed_tools=["Read", "Grep"]
```

Any tool in the session that is missing from both `allowed_tools` and `disallowed_tools` remains callable. When such a call needs approval, it falls through to the permission mode, the session-wide setting such as `default`, `acceptEdits` or `dontAsk`. Marco can put the bare name `Edit` in `disallowed_tools`, which removes that tool's definition from the request, or run in `dontAsk` mode, which turns each prompt into a denial.